Marta runs a small logistics firm and has Claude pull nightly shipment files from a supplier's decade-old file server. Claude does this in a Cowork task on her laptop, where it runs shell commands in a virtual machine (VM). The host is allowed in her network settings and the transfer works, so she assumes it always will.

She should plan for a date. Starting January 4, 2027, shell commands in a Cowork task might not connect to servers that support only finite field Diffie-Hellman key exchange or DSA keys. Those are the outdated encryption methods that the change concerns. Marta can't tell which methods the supplier's machine offers, so she asks its administrator to check the server and to update it if finite field Diffie-Hellman or DSA keys are all that it supports.